A Claude Enterprise admin who wants a written account of how a team works with Claude can have Claude produce one. Claude bases it on a sample of that team's sessions, not on all of them. The result must not be used to judge an individual's performance or to make employment decisions, since it was not built for that. The feature is disabled by default, sits in Analytics, and is named smart reports.